A bike-share operator's developer is building a config validator for the job that charts the rider-help assistant's Claude token use. The validator should reject any setting that asks for more data points than one report allows, so it needs the ceiling for each resolution.

The job calls `/v1/organizations/usage_report/messages`, the usage endpoint of the legacy Usage and Cost API for Claude Console organizations. That endpoint aggregates usage into time buckets, which are fixed intervals, and the cap depends on how wide they are. At `1m` the maximum is 1,440 buckets, at `1h` it is 168, and at `1d` it is 31. Those caps work out to one day of minutes, one week of hours, and 31 days. New integrations should use the Usage and Cost Analytics API, which is in beta.